# A note to a new teammate: our cached system prompt in Ruby

Welcome aboard. The first file you will open is the one where our support bot calls Claude Opus 5.6 through the Anthropic Ruby SDK (the `anthropic` gem). It uses prompt caching on the Claude API for the long product handbook that goes out with every request, and four details in it tend to puzzle newcomers.

```ruby
message = client.messages.create(
  model: :"claude-opus-5-6",
  max_tokens: 16000,
  system_: [
    { type: "text", text: tone_rules },
    { type: "text", text: handbook, cache_control: { type: "ephemeral", ttl: "1h" } }
  ],
  messages: [{ role: "user", content: question }]
)

puts message.usage.cache_creation_input_tokens
puts message.usage.cache_read_input_tokens
```

You will want to delete the underscore in `system_:`. Leave it. The SDK spells the keyword that way so that it does not shadow Ruby's `Kernel#system`.

The value is an array of text blocks, and we write them as ordinary hashes. The SDK accepts hashes there through its `OrHash` type alias, so no block objects have to be built. A cached block has three keys: `type`, `text` and `cache_control`.

Notice that only the handbook block carries the `cache_control` marker. The marker goes on the last block of the `system_:` array, so if you append a third block, move the marker onto it.

Our marker asks for a 1-hour TTL (time to live). The basic form is `{ type: "ephemeral" }`, and the longer-lived form keeps `"ephemeral"` as its type and adds `ttl: "1h"`. The duration never replaces the type.

After any edit to this call, read the two printed numbers. `cache_creation_input_tokens` and `cache_read_input_tokens`, both under `message.usage`, are how you verify whether the request hit the cache.